A game studio's shader debugging chat runs on Claude Opus 5.5, with large amounts of engine code pasted into one conversation. A "dig deeper" button and a "follow our style rules" button each make the next request cost far more than its neighbors.

Both buttons disturb prompt caching on the Messages API. In Anthropic's October 2026 test on Claude Opus 5.5, with a cached 101,000-token conversation and the 5-minute cache, the prompt side of one request cost $0.50 after a system prompt edit and $0.41 after a top-level effort change, at list prices. A mid-conversation system message or a per-message effort change cost $0.020, because the history was read from the cache.

"Dig deeper" should send a per-message effort change, and the style rules should arrive as a system message. Editing the system prompt while returning an earlier thinking block can also get a 400 error on the Claude API.